**Q: How many tools does the DataGrail Claude plugin have, and what do they cover?**

The DataGrail plugin's listing in the Claude marketplace names 24 tools. Going by their names, they span several areas of privacy operations. Integrations are represented by tools such as `fetch_my_integrations`, and cookies and consent by `fetch_cookies` and `get_consent_updates`. Privacy requests and tickets appear in `get_request_policies` and `search_tickets`. Assessments have `search_assessments`, inventory has `search_inventory`, and risks have `search_risks`. Most of the names begin with `fetch_`, `get_` or `search_`; the two exceptions among the 24 are `add_system` and `submit_product_feedback`.